choose-sale-dates, a skill in the Claude marketplace plugin Sale & Profit Check for Etsy, shows the next good moments for an Etsy sale, such as Black Friday or Mother's Day. It also checks the profit for a discount percentage that the seller has planned. The skill is intended for cases where a seller asks when to run a sale or wants a sale plan.